Asking for permission before each of several paid timing runs is not how Claude API latency testing is meant to go. When a baseline and a few candidate changes will take multiple billed runs to compare, the user is asked once for a sum that covers the lot. Runs within that sum then proceed without new approvals, while anything that would exceed it is not authorized. That single approved sum is the testing budget.